**Q: I'm writing a little bot with the Zoom Video SDK for Windows. What do I need to pass to get it into a session, and does audio connect at that moment?**

Fill a `ZoomVideoSDKSessionContext` with a `sessionName`, a `userName` and a JWT `token`, then call `sdk->joinSession(context)`. In the example from the Zoom plugin's "SDK Architecture Pattern" guide (anthropics/knowledge-work-plugins), audio does not connect at join time: the guide sets `context.audioOption.connect = false` so that audio is connected later, in the `onSessionJoin` callback.

```cpp
ZoomVideoSDKSessionContext context;
context.sessionName = L"my-session";
context.userName = L"Bot";
context.token = L"your-jwt-token";
context.audioOption.connect = false;  // Connect audio in onSessionJoin
sdk->joinSession(context);
```

Inside `onSessionJoin`, the guide starts audio with `sdk->getAudioHelper()->startAudio()`.